**`SSE connect failed (no response in 30s)` and `SSE liveness timeout`**

`SSE connect failed (no response in 30s)` and `SSE liveness timeout` are log messages from a Claude Code self-hosted runner on v2.1.287 or later at the default `--log-level info`. They concern the event stream, the open response that carries a session's messages from Anthropic. Either one calls for three proxy checks: that it forwards the request, that it passes the response's headers and data through as they arrive, and that it doesn't drop the connection. Self-hosted environments are in public beta on Team and Enterprise plans.